Lena configured her support agent with an MCP server for ticket lookups, then created a locked-down environment listing only her company's API domain. She had expected the ticket server to be permitted automatically because the agent already knew about it.

In the beta Claude API, a `cloud` environment with `limited` networking has a flag for this case, `allow_mcp_servers`. When it is `true`, outbound access is permitted to the MCP server endpoints configured on the agent, in addition to the domains in `allowed_hosts`. Its default is `false`, so Lena has to set it herself in the `POST /v1/environments` body:

```json
{
  "name": "support-agent",
  "config": {
    "type": "cloud",
    "networking": {
      "type": "limited",
      "allow_mcp_servers": true,
      "allowed_hosts": ["api.example.com"]
    }
  }
}
```

The flag covers endpoints configured on the agent, not MCP servers in general.